Five decisions shape how an agent team divides its work: who receives which kind of task, how many subagents run simultaneously, what the lead handles personally, which chores are too minor to hand off, and when a many-piece job should go to a dynamic workflow run. No orchestration code is needed to express them, because the coordinator agent receives delegation tools automatically and decides when to use them. A developer writes these rules in plain language in the coordinator's `system` prompt when setting up a Claude Managed Agents multiagent session (beta).